An automatically raised spend limit can still show its higher amount after the raise's expiry time has passed. The raise expires when the limit's next period begins, but the raised amount stays until Anthropic reverts it some time afterwards. For this reason the RFC 3339 timestamp may already be behind the current time when read. In the Anthropic Terraform provider, that timestamp is `expires_at`, nested under `items.auto_raise` in `anthropic_effective_spend_limits`.

```hcl
data "anthropic_effective_spend_limits" "report" {}

output "expiries" {
  value = [for r in data.anthropic_effective_spend_limits.report.items : r.auto_raise.expires_at if r.auto_raise != null]
}
```